The Zoom Event Pipeline is the asynchronous half of the reference architecture in the Zoom plugin's REST + webhooks chaining guide, found in Anthropic's knowledge-work-plugins repository. Events leave Zoom and arrive at a webhook ingress, which performs signature verification and URL validation. From there they pass to a queue, then to event processors. The last stage is state projection and downstream notifications.